**Q: After a long Claude Code session compacts, does Claude still know which skills I have available?**

Yes, on Claude Code v2.1.304 or later. Skill descriptions are part of the startup content loaded into the context window before you type. When compaction summarizes the conversation, Claude Code rebuilds those descriptions from your current skills and reloads them. This behavior requires v2.1.304 or later, so check your version if you plan to rely on it.

Descriptions are handled separately from the bodies of skills you have already invoked. Invoked bodies are added back only up to a per-skill and a total token limit, with the oldest dropped first.